In a lab-data notebook product, the developer tracks Claude's sandbox by resetting a variable from each response. After one reply arrives without sandbox details, the variable is cleared and the following requests go out with no ID.

The sandbox is the container used by code execution, a server-side tool on the Claude API. A manual loop should send the last `container.id` it received as `container` on every later request. A later response may have no `container`, and in that case the application keeps the ID it already has. In Python, update the variable only when a container is present:

```python
if response.container:
    container_id = response.container.id
# otherwise container_id keeps its previous value
```

Then pass `container=container_id` to the next `client.messages.create` call. Omitting it when resuming a paused turn (`stop_reason: "pause_turn"`) puts the work in a new container, without the files written before the pause.